Spotting stale deals in HubSpot depends on the deal's "Last Activity Date", and the property name behind that label is easy to guess wrong. According to `hubspot-fields.md`, the reference file for the `crm-autopilot` skill in Anthropic's Small Business plugin, no property called `hs_lastactivitydate` exists, so the skill should not search for it. The field it reads for that date on the deal object is `notes_last_updated`.